Developer experience and ecosystem adoption is the MCP Apps Working Group workstream that covers the reference host, authoring tools, examples, documentation, accessibility, and discovery coordination. MCP Apps is the official extension for interactive user interfaces over the Model Context Protocol (MCP). The group's charter (initial version 2026-05-21) gives this workstream the status Maintained and names @idosal as its champion.